`files/_data.jsonl`, the content file in a Compliance API ZIP export of a Claude Data dashboard or Claude Motion film, is cut short at 30 MiB, at about 10,000 records or after a time limit. These limits can change, and the response is still a `200` when one is reached. A dashboard loses its saved query results first, then its saved rows. A film loses its list of media files first, then its code and editors' changes.